**Can I manage Adobe Workfront work from inside Claude, or do I have to keep switching over to Workfront?**

You can do it from Claude. Adobe Workfront is a plugin listed in the Claude marketplace on claude.com, where it carries the tagline "Manage planning, projects, tasks, and approvals." With it, users can search, summarize, create and update five kinds of items directly from Claude: projects, tasks, workspaces, planning records and approvals. That set of actions covers both reading existing work, through search and summaries, and changing it, by creating new items or updating ones that already exist. The marketplace page offers an "Add to Claude" button for adding the plugin.